**Can a different model fix imprecise clicks?**

It can help, because click precision in Claude's computer use tool varies by model. Consider an agent on the beta `computer_20251124` version that runs Claude Opus 4.6 and has to shrink its screenshots heavily. One alternative is Claude Opus 4.7, whose higher resolution limit calls for less shrinking and whose precision is roughly level with the Sonnet model of this group. The other is that Sonnet model itself, Claude Sonnet 4.6, which clicks more precisely than Claude Opus 4.6 and is more robust to heavy downscaling.